An `"only"` filter in the `url_sources` parameter of the Claude API's web fetch tool admits URLs from the named tools' results and no others of that kind. That makes it the stricter option when a toolset grows, because a tool added to `tools` later is not a URL source under `"only"`. An `"except"` filter works the other way, and the new tool counts as a source. This example assumes a client tool named `lookup_docs` is defined in `tools`:

```json
"url_sources": {
  "client_tool_results": {
    "type": "only",
    "tools": [{ "type": "tool_reference", "name": "lookup_docs" }]
  }
}
```